The MCP calculator tests in `test_mcp_calculator.py`, part of the end-to-end suite of the Claude Agent SDK for Python, exercise MCP (Model Context Protocol) integration with calculator tools. The e2e-tests README says that each of them validates four things. First, tools are actually called, which shows as a `ToolUseBlock` present in the response. Second, correct tool inputs are provided. Third, expected results are returned. Fourth, the permission system is enforced.